**Operator state in a running conversation: a study of valid turn sequences**

An operator is the party that runs an application on the Claude API. Sometimes the operator has something new to tell the model partway through a conversation, such as a mode switch or injected state ("the user's cart now holds two items"). On models that support it, the developer appends a `{"role": "system", ...}` entry to `messages` and leaves the top-level `system` parameter alone. The cached prompt prefix survives, and the entry carries operator authority.

Placement depends on the entry's neighbours:

| Sequence in `messages` | Valid? | Reason |
|---|---|---|
| user, system | Yes | Follows a user message and is last |
| user, system, assistant, user | Yes | An `assistant` turn comes next |
| user, assistant ending in server-tool use, system | Yes | That kind of `assistant` message may precede it |
| user, system, user | No | Neither last nor followed by an `assistant` turn |
| user, assistant (text only), system | No | The preceding message does not qualify |
| system, user | No | It cannot be `messages[0]` |

In the Anthropic Python SDK a valid sequence goes through the ordinary `client.messages.create` method, and no beta header is involved. A model that lacks the feature returns a 400 error.

The reply is read as for any other request. `response.content` is a list whose items may be `TextBlock`, `ThinkingBlock`, `ToolUseBlock` or other block objects, so the type check precedes any access to `.text`:

```python
for block in response.content:
    if block.type == "text":
        print(block.text)
```